**Naming the proxy ports for confined commands**

Yusuf, a network engineer, is asked to review a new agent. His team runs one proxy for HTTP traffic and another that speaks SOCKS, and he wants the port numbers declared in the agent's configuration for the network requests its confined shell commands make.

The TypeScript Agent SDK has two fields for this in `SandboxNetworkConfig`, the object under `network` in the `sandbox` option of `query()`. `httpProxyPort` sets the HTTP proxy port for network requests, and `socksProxyPort` sets the SOCKS proxy port. Both are of type `number` and default to `undefined`:

```typescript
sandbox: {
  enabled: true,
  network: { httpProxyPort: 8080, socksProxyPort: 1080 }
}
```

The port values above are Yusuf's own. These network settings apply to sandboxed Bash commands when `enabled` is `true`, and they do not restrict the WebFetch tool.